**Q: What actually moves over the wire between Anthropic and my cloud once CMEK is on? I'm wondering if my KMS sees our chats.**

Your key management service (KMS) never receives them. Under customer-managed encryption keys (CMEK), your stored data stays at Anthropic, where data keys encrypt and decrypt it. The things that cross between Anthropic and your cloud are those data keys: Anthropic asks your KMS to wrap (encrypt) or unwrap one when it writes or reads data. So the split is simple. Your key lives in your cloud and never leaves the KMS, your stored data lives at Anthropic and never goes to the KMS, and only data keys travel.